In a running-coach app, two kinds of notes are tangled in one place: training principles written by staff coaches, and each runner's injuries, paces and goals. The agent should update the second kind freely and leave the first alone.

Claude Managed Agents handles this by attaching several memory stores (public beta; persistent collections of text files) to one session, up to 8. Splitting makes sense when slices of memory have different owners or lifecycles. Here that means a read-only shared-reference store plus a read-write per-user store, shown in Python:

```python
session = client.beta.sessions.create(
    agent=agent.id,
    environment_id=environment.id,
    resources=[
        {"type": "memory_store", "memory_store_id": coaching_store.id, "access": "read_only"},
        {"type": "memory_store", "memory_store_id": runner_store.id, "access": "read_write"},
    ],
)
```

Each store gets its own directory at `/mnt/memory/<store-name>/`. On self-hosted sandboxes, `bash` can still alter the local copy of a read-only store.